**Q: SUSAR in Anthropic's clinical-trial-protocol skill: what is it, and who gets told?**

SUSAR stands for Suspected Unexpected Serious Adverse Reaction. The clinical-trial-protocol skill, found in the anthropics/healthcare repository, defines it as an event meeting three conditions together: it is serious, it is unexpected, and it is related to the study intervention. In the skill's terms, "related" covers the attributions Possible, Probable and Definite. "Unexpected" means the event is not listed in reference documents such as the Investigator's Brochure or device labeling, or differs from what is listed by greater severity, greater frequency or a different body system.

SUSARs receive expedited reporting. The sponsor reports them to FDA within regulatory timeframes, and investigators at every site are notified.